**Fakechat**

Fakechat is an officially supported demo channel for Claude Code. Channels, which are in research preview, are MCP servers that push events into a session that is already running. Fakechat serves a chat UI on localhost, and it has nothing to authenticate and no external service to configure. Once it is installed and enabled, text you type in the browser arrives in your Claude Code session, and Claude's answer comes back to the browser. It is a way to test the channel flow before moving to Telegram, Discord, or iMessage.